# Risk register: one-way outcomes with the Anthropic Terraform provider

This register lists changes that a later `terraform apply` will not simply reverse.

**R1. Workspace archived.** Trigger: destroying `anthropic_workspace`. Impact: the workspace is archived for good, and so are its Developer API keys. Control: list who depends on those keys before approving.

**R2. Service account archived.** Trigger: destroying `anthropic_service_account`. Impact: permanent archiving of the account and of its service account keys. Control: confirm that no job still authenticates with them.

For R1 and R2, note that a resource with deletion protection turned on makes `terraform destroy` fail with an error instead. Only some resource types have that protection.

**R3. Encryption key bound to a workspace.** Trigger: attaching a key managed by `anthropic_external_key`. Impact: the attachment cannot be reversed, and destroy deletes the key configuration only when no workspace, active or archived, uses the key. This interacts with R1, because an archived workspace keeps blocking the deletion. Control: treat attachment as final; to end Terraform's management of the key, add a `removed` block that contains `lifecycle { destroy = false }`.

**R4. Resources orphaned by an organization switch.** Trigger: pointing an existing configuration at another organization. Impact: the provider can halt with `Resource belongs to another organization`, but that stop is not guaranteed. If the plan proposes creating a resource again and is applied, the original is left outside Terraform. Control: after any switch, read the plan and question every create for something that already exists.